**We have hundreds of managed identities in our Entra tenant. Do I need to do anything to keep the unrelated ones away from Claude?**

Yes, and the federation rule is where you do it. Once the app registration representing the Claude API audience exists, every identity in the Microsoft Entra tenant can request a token for it. Matching `audience` and `tid` (the tenant ID) alone therefore does not identify a specific workload.

Add a match on `oid`, the identity's object ID, or on the client ID claim (`azp`, or `appid` in v1.0 tokens). A rule that omits such a match authorizes every managed identity and service principal in the tenant. So does a rule whose `subject_prefix` is a wildcard or only part of a GUID.